**Scope of fallback credit**

Fallback credit, a Claude Platform beta (`fallback-credit-2026-07-01`), applies to one portion of a retry: the part that the first model, the one that refused, read from its cache. It is not a credit for the whole request. As a result, a retry can report `usage.fallback_credit.status` as `redeemed`, confirming that the token worked, and still include a billed cache write for content outside that portion.